A red-team skill is something Claude can follow to argue the bear case, the pessimistic view, against an investment team's own thesis. Anthropic's guide "The AI investment firm" says Claude can do this before a pitch or an investment-committee meeting. The guide groups red-teaming with deep research and diligence as one of its main front-office use cases.